**MCP tools**

A tool in the Model Context Protocol (MCP) is a function that the model calls, based on the user's request, and that the MCP server runs. Tools are able to write to databases, call external APIs, modify files, or trigger other logic. Typical examples include searching flights, sending messages and creating calendar events. Of the three building blocks of an MCP server, tools are the one under the model's control.